**How dpa-review cites a prior finding**

The `dpa-review` skill in Anthropic's privacy-legal plugin tells Claude to cite any prior output it finds, such as a triage, inside the Data Processing Agreement review. It offers two templates. One reads: "Prior triage ([date]) rated this [risk level] and conditioned approval on [X]. This DPA review is consistent with that finding." The other reads: "Prior triage ([date]) rated this [risk level]. This DPA review departs from that finding because [reason — new facts, different scope, contract term that changed the picture]."